Strava's listing in the Claude marketplace names eight tools for the integration. In the order that the listing gives them, they are:

- `health`
- `get_athlete_profile`
- `list_activities`
- `get_athlete_zones`
- `get_activity_streams`
- `get_activity_performance`
- `get_club_info`
- `get_gear`

Six of the eight names begin with `get_`, one begins with `list_`, and `health` has no prefix.